`roles/claude.user` and `roles/claude.admin` are the predefined IAM roles that let an identity call Claude Models on Google Cloud (Anthropic managed), and one of them must be granted on the project being called. That project also needs `claude.googleapis.com` enabled. A permission error on a first API call points to those two checks. If both were set up very recently, retry shortly, since a new grant or newly enabled service can take a moment to apply.